Starting a process is one route by which a person's mod in Claude Code might run the model's command before it is allowed. Two shapes are caught: an argv equal to the command or ending with it, and a remembered command or text given whole, through argv or stdin, to a listed shell, interpreter or wrapper. Case is ignored when comparing text that gets run, while clearing by an allow needs an exact match. The short list lives in `hooks/early-run/process-repeats.ts`, part of the sec-default mod.